# Decision Guide: Responding to an Idle Managed Agents Session That Has a Budget

A Claude Managed Agents (beta) session with a budget, a cap on list cost, can go idle because of the cap or because a tool call needs an answer. The right response depends on the session-level `stop_reason`, carried on `session.status_idle`.

**Which value should the client read?** Use the session's value. A thread can show `end_turn` on its `session.thread_status_idle` event when its final request finished the turn and crossed the cap at once, and in that case only the session-level value reveals `budget_reached`.

**If the session reports `requires_action`,** answer the pending tool ask, which is a tool call waiting for a confirmation or a result. This value also appears in a mixed state, where one thread waits on a tool ask while another sits paused at the cap. The session then says `requires_action` and not `budget_reached`. Answering triggers no model request, so the client replies in the ordinary way.

**If the session reports `budget_reached`,** follow three rules:

- Read the spending from the preceding event. It is always `session.usage`, which holds cumulative usage and tracked list cost.
- Hold new work. Only the settle events `user.tool_confirmation`, `user.tool_result`, `user.custom_tool_result` and `user.interrupt` get through. A `user.message`, like any event that starts work, receives a 400 that lists those four.
- Decide whether the job deserves more spending. If it does, update the session's budget, because no event can lift the pause. The paused work continues by itself after the update is accepted.